The file `skills/general/references/authorization-patterns.md` is a reference inside the Zoom plugin for Claude, a partner-built plugin in the GitHub repository anthropics/knowledge-work-plugins. Titled Authorization Patterns, it covers permission validation middleware and role-based access control for Zoom API integrations. It carries a note about its own scope: the patterns are implementation patterns for the developer's application, offered as examples of how to structure authorization logic in one's own backend. They are not Zoom's internal authorization mechanisms.